**Why a row or recent traffic is missing from directory metrics**

Suppose a tool received 4 calls, or one Claude product sent a server 30 calls, and neither has a row in the developer portal. Both fall under the cutoffs: per-tool rows and time windows need at least 5 calls, and per-product rows need at least 50. Very recent traffic can also be absent, since calculation is daily with a lag of as much as 24 hours. These rules apply to the Claude directory server metrics, which are in beta.